**How does the legal-clinic memo organize the stuff it can't answer yet?**

The memo skill (`/legal-clinic:memo`) in Anthropic's claude-for-legal repository calls these "open questions," meaning things the memo can't answer without more information, and sorts them into three kinds. Factual questions cover what is not yet known from the client. Legal questions cover what needs research, and the memo template notes that these feed the `/research-start` command. Strategic questions are judgment calls for the student and the supervising professor, and the template marks them for discussion with the professor. A student reading the memo finds the three lists under the Open Questions heading.